**Which stream failures to retry**

An event stream can break or close quietly before a turn finishes in a Claude Managed Agents session with async tools (calls run while the agent continues). For a quiet close and for most failures, the Python client waits with `time.sleep(1)` and opens the stream again. Four statuses are treated as reasons to give up and propagate the exception: 400, 401, 403 and 404. The loop tells them apart by reading `getattr(error, "status_code", None)` on the exception that it catches, `anthropic.APIError`.